Not every team using Claude with Google Cloud has to configure Workload Identity Federation (WIF), the mechanism that swaps a Google-signed identity token for a short-lived Claude API access token. One group skips registering the Google issuer and binding service accounts, and authenticates with Google Cloud credentials instead: those who use Claude Models on Google Cloud (Anthropic managed).